**Two of the causes seem to apply at once for `was found without a corresponding ... block`. Which do I fix?**

*On call, Claude API. The previous `stop_reason` was `tool_use`, and the message also says a tool wasn't provided.*

Take the first match in a fixed order. This error means your follow-up request is preventing a waiting server tool from running. Check:

1. The request no longer defines the tool. Resend the same `tools` array, plus the same `mcp_servers` for an MCP tool.
2. The previous `stop_reason` was `tool_use`. Send only `tool_result` blocks.
3. The previous `stop_reason` was `pause_turn`. Remove the user message you added.

Your error text points to the missing definition, which is case 1, so restore the `tools` array.